`web_search_requests` and `web_fetch_requests` are counters that a Claude API response places inside `usage.server_tool_use`. A request with one web search reports:

```json
{
  "usage": {
    "input_tokens": 105,
    "output_tokens": 6039,
    "cache_read_input_tokens": 7123,
    "cache_creation_input_tokens": 7345,
    "server_tool_use": {
      "web_search_requests": 1
    }
  }
}
```

A request with one web fetch reports `"web_fetch_requests": 1` in the same object. The two counters differ in billing. Web search requests are charged in addition to token usage, whereas web fetch requests add no charge beyond standard token costs.